Chloe had a Claude Code agent that combed through dependency reports, a slow job that she never wanted to sit and watch. She asked for it to run out of the way each time, and when several such agents piled up she wanted a quick way to stop them.

Claude Code 2.1.49 (February 19, 2026) added both pieces. Agent definitions gained a `background` setting that makes the agent always run as a background task:

```yaml
background: true
```

The release also added a Ctrl+F keybinding to kill background agents. It used a two-press confirmation, so killing the agents took a second press. Chloe put `background: true` in her dependency agent's definition once, and pressed Ctrl+F twice when she needed to kill the background agents.